**Cases, transcripts**, found under **Data retention** when you select a workspace on the Claude Console's Workspaces page, should show your bucket for an Enterprise Frontier Safeguards (EFS) workspace. Two results mean you need help: the entry is missing, or it shows anything other than your bucket. In either case, contact your Anthropic account team before you send real traffic. This applies to the EFS beta on Claude Models on Google Cloud (Anthropic managed).